# Why driver output is validated at the API and not in the SDK

A driver is the code that operates a browser or desktop for the beta browser and computer toolsets in Anthropic's Python and TypeScript SDKs. The SDK provides no ready-made one, just as it provides no browser, desktop or URL policy. Drivers are either taken from a partner integration or written by the developer. The SDK builds each `tool_result` from what the driver returns, and two kinds of output can leave the SDK without complaint and still be refused by the Claude API.

The first is the browser's state report, produced by the `_browser_state` method in Python and by `browserState` in TypeScript. The API has rules for it covering unique tab IDs, the number of tabs, and having one tab active, and it rejects a report that breaks them. The SDK never tests ID uniqueness or tab count, and it tests for an active tab only some of the time. A driver that gives two tabs the same ID therefore hears about the mistake from the API.

The second is imagery from the computer toolset. Its `screenshot` and `zoom` tools each give Claude one image block, and the SDK doesn't resize it. If the image is over the limits of the model in use, the API rejects it.

For a driver author, this means two jobs before anything is returned: confirm that the tab list obeys the API's rules, and size each desktop image to fit the chosen model's limits.